Whether an invention fits a particular company's patent strategy is not something legal doctrine can answer, so a first-pass disclosure review needs a step that consults the company's own plans. In Anthropic's claude-for-legal repository, the ip-legal plugin's `/ip-legal:invention-intake` skill assigns that job to its strategic value screen, numbered Screen 6. The check is made against the practice profile, where the company's patent strategy is recorded, and it is where the review turns from doctrinal questions to company-specific ones.